In a flat-pack furniture assembly helper, asking about the first step highlights steps one and two together. The steps are sent to `claude-opus-5-6` as separate text blocks, and the highlighting code loops from the start value through the end value inclusive.

The bug lies in how the range is read. For a custom content document (one whose text blocks the developer defines), the Claude API's citations feature returns a `content_block_location` citation. Its `start_block_index` is 0-indexed, and its `end_block_index` is exclusive: the end value names the first block outside the citation. A start of 0 with an end of 1 means the first block and nothing else.

Python slices follow the same convention, so the values can be used unchanged:

```python
steps = ["Lay out the panels.", "Insert the dowels.", "Attach the legs."]
citation = {"start_block_index": 0, "end_block_index": 1}

cited = steps[citation["start_block_index"]:citation["end_block_index"]]
# ["Lay out the panels."]
```